**Lab exercise: build a model-to-limits table at gateway startup**

A proxy in front of the Claude API needs to know, for any model string, which organization limits apply. This exercise builds that table with the Python SDK and Claude Platform's Rate Limits API. Put an Admin API key in `ANTHROPIC_API_KEY` first, because the default client reads it from there and keys scoped to a single workspace don't work.

```python
client = anthropic.Anthropic()

rate_limits = client.organization.rate_limits.list()

limits_by_model = {}
for entry in rate_limits:
    values = {limit.type: limit.value for limit in entry.limits}
    if entry.models:
        for model in entry.models:
            limits_by_model[model] = values
    else:
        print(entry.group.type, values)
```

Step 1 is the call. `list()` reads `/v1/organizations/rate_limits`, whose JSON body has a `data` array and a `next_page` field. The `for` loop requests further pages on its own, so the code never handles `next_page`.

Step 2 is reading an entry. Each item in `data` describes one rate limit group and carries an `id`, `"type": "rate_limit"`, a `group` object, `models`, and `limits`, a list of `{type, value}` pairs. The dictionary comprehension turns those pairs into a mapping.

Step 3 is the branch. In Anthropic's sample response, the `batch` group has `"models": null`, no `display_name`, and just one limiter, `enqueued_batch_requests`. Without `if entry.models`, the inner loop would try to iterate over nothing and fail on that entry.

To check the result, look at how the keys were chosen. The table uses `models` rather than the group's label, since a label can omit models. In the sample, `claude-opus-5-5` and `claude-opus-5-6` both sit under "Claude Opus 5.5". The two keys point to one shared set of limits, so the proxy should count Claude Opus 5.5 and Claude Opus 5.6 traffic together.